The validation agent template in the plugin-dev toolkit's `system-prompt-design.md`, found in Anthropic's `claude-plugins-official` repository, closes with three edge cases for agents that validate, check or verify. It tells the agent what to do when a target is clean, when violations are too numerous, and when the rules themselves are ambiguous.

```markdown
**Edge Cases:**
- No violations: Confirm validation passed
- Too many violations: Group by type, show top 20
- Ambiguous rules: Document uncertainty, request clarification
```